Ingrid builds an MCP server that books meeting rooms in the background. Sometimes a job can't continue until someone answers a question, and she wants to test that pause by hand.

The MCP Inspector web client handles this for modern-era tasks (the 2026-07-28 revision, where tasks are the `io.modelcontextprotocol/tasks` extension). A task that needs more information moves to `input_required`. The Inspector shows the task's embedded elicitation, its request for input, in the pending-request modal, which is the dialog the web client opens whenever a request is waiting on the user. When Ingrid answers there, the Inspector sends `tasks/update` carrying the `inputResponses`, and the next `tasks/get` poll completes. To verify her server, she runs the tool, waits for the modal, answers, and checks that `tasks/update` went out.